# Worked Example: A Fixed Transcript Path for Tenant A

A host application embeds Claude Code and gives each session its own config directory. It wants tenant A's data under `/srv/tenant-a`, in a project directory with a predictable name.

**Step 1: relocate storage.** The `CLAUDE_CONFIG_DIR` environment variable takes Claude Code's storage, session transcripts among it, off `~/.claude`. On its own, it leaves the project directory named after the whole working directory path.

**Step 2: pick the name.** With Claude Code v2.1.234 or later, `CLAUDE_CODE_PROJECT_DIR_NAME` set alongside `CLAUDE_CONFIG_DIR` replaces the derived name with one you choose. Both variables go in the shell environment that starts `claude`:

```bash
CLAUDE_CONFIG_DIR=/srv/tenant-a CLAUDE_CODE_PROJECT_DIR_NAME=work claude
```

**Step 3: read off the result.** The working directory no longer affects these paths.

| Data | Location |
| - | - |
| Session transcripts | `/srv/tenant-a/projects/work/` |
| Auto memory | `/srv/tenant-a/projects/work/memory/` |

**Step 4: see what a forgotten variable does.** Suppose a later launch leaves the name out:

```bash
CLAUDE_CONFIG_DIR=/srv/tenant-a claude
```

Claude Code now reads and writes the directory with the derived name rather than `work`. The host should supply `work` on every start that uses `/srv/tenant-a`.

**Step 5: get back to earlier work.** Pressing `Ctrl+A` in the session picker lists the interactive sessions stored under the chosen name. When the session ID is known, this command resumes the session whether it was saved under `work` or under the derived name:

```bash
claude --resume <session-id>
```